**Which request parameter sets how long Claude's shell commands may run? I can't find one in the tool definition.**

The timeout lives in your code, not in the request. The Claude API's bash tool is a client tool, and its definition requires just two fields:

```json
{"type": "bash_20250124", "name": "bash"}
```

Claude's part is to determine which command to run, which it sends in a `tool_use` block. Everything else belongs to your application: starting and keeping the shell process, enforcing a timeout on each command, and applying safety checks before anything runs. When a command hangs, your application kills the shell and every process it started, then restarts the session. For safety, validate commands against an allowlist and run the whole session inside a container or a virtual machine.